The QuickBooks report traps file of Anthropic's Small Business plugin forbids skills from quoting `summary.totalReceivables` or `summary.totalPayables` when the value comes from a constrained call, meaning an aging call limited with something like `top_n`. It allows for the case where the constrained call is the only one available: the skill then labels the figure "top N only" in its output and says out loud that the number is limited in this way.